**Q: At the top of my deploy script I have `ant auth status || exit 1`, to bail out early if Claude API auth is broken. Good pattern?**

Take that line out. The `ant auth status` command in the `ant` CLI reports status and doesn't perform a health check, so its exit status is nothing to script against.

The command is meant for diagnosis. It prints which credential source the CLI selected, the active profile, the workspace the active token is scoped to, and the configuration directory paths. When a workload picks the wrong credential or workspace, run it and read the rows marked `(active)`. Just don't let its exit code decide whether your script continues.